**My connect token swap on a Docker Compose MCP tunnel (Claude Enterprise) failed, and I won't be able to fix the cause until tomorrow. I removed the second tunnel client and the old one is still running, so can I leave it like this?**

Put the old token back first. The old tunnel client is still serving, but it reads whatever `data/connect-token` holds if it restarts, and that file now contains the new token. From the deployment directory, run the same command that stored the new token and enter the old one from your secrets manager:

```bash
(
  sudo -v && printf 'Connect token: ' && read -rs TOKEN; echo
  [ -n "$TOKEN" ] && printf %s "$TOKEN" |
    sudo install -m 0400 -o 65532 -g 65532 /dev/stdin data/connect-token &&
    sudo ls -l data/connect-token
)
```

The listing should show the current time and a size above zero.